The pia-generation skill's default Privacy Impact Assessment template (privacy-legal plugin, Anthropic's claude-for-legal repository) sets out what its first three numbered sections contain. The description of processing names specific data fields, not "user data," along with data subjects, purpose and whether collection is new. The lawful-basis table gives a basis for each purpose, adding a balancing test summary for legitimate interest or, for consent, how it was obtained. The data flow section covers collection, storage, access, sharing (including which DPA governs it) and retention.